The header `x-should-retry: false` cancels a retry that the status code would otherwise call for. It matters for Delete project in the Compliance API (Claude Enterprise only) when the target is a project in claude.ai's new projects experience. With the header present, the client does not repeat the call, even on a 5xx or 429. Without it, a 5xx is repeated with backoff, and a 429 is repeated after at least `retry-after` seconds.